**I thought the Claude Tag API couldn't touch a Bundle's list of allowed domains. Is that still true?**

That changed on December 22, 2026, when the Claude Tag API became able to manage a Claude Tag Bundle's allowed or blocked domains. Both directions are covered, so you can manage the domains that a Bundle allows as well as the ones that it blocks.

The domain endpoints were released in beta for Claude Enterprise organizations, and they require the `experimental-claude-tag-2026-10-21` beta header. If you already have an Enterprise Admin API key with the `write:claude_tag` scope, that existing key is able to make the domain changes.